**A concision prompt for Claude Sonnet 5**

A concision prompt is an instruction that lowers how much Claude Sonnet 5 writes. One example wording is:

```text
Provide concise, focused responses. Skip non-essential context, and keep examples minimal.
```

More instructions can be added to target a specific habit, such as over-explaining. For these, positive examples that demonstrate the right level of concision tend to be more effective with Claude Sonnet 5 than negative examples or lists of things the model should not do.